**I have a folder of saved Claude API conversations. What commands test them for invalidated thinking blocks?**

Use the preserved-thinking probe, with one conversation per file, captured on your target model (Claude Sonnet 5.5, for instance):

```text
python3 shared/preserved-thinking-migration/drop_block_probe.py captures/ --dry-run
python3 shared/preserved-thinking-migration/drop_block_probe.py captures/ --yes --count-tokens --mode error
python3 shared/preserved-thinking-migration/drop_block_probe.py captures/ --yes --json probe.json
python3 shared/preserved-thinking-migration/drop_block_probe.py captures/ --yes --mode error
```

The first validates the capture, prints the plan and sends nothing. The second is a free pass on the token-counting endpoint, where 400s mark the breaks. The third replays in `drop_block` mode, in which the API removes blocks whose earlier history changed. The fourth sets `prefix_mismatch_behavior` to `"error"` so you can read the 400 text. The last two are billed `/v1/messages` replays.